Several thousand supplier agreements have landed on a paralegal's desk during an acquisition, and the deal team wants to know which ones mention termination rights. Opening each file would take weeks, and any summary she hands over has to point back to the actual text.

Harvey, the Claude-powered legal AI platform, offers a document analysis feature for this kind of job. According to its Claude Marketplace listing, users upload contracts, filings, or case materials and ask questions across thousands of documents at once. Harvey reads across all of them, answers the questions, and shows exactly where in the documents it found support. The paralegal would upload the agreements, ask her question about termination rights, and use the locations Harvey shows to check each answer against the contract language.